A faster response to storms depends on sending utility technicians to the highest-priority sites and coordinating teams from different utilities. Both steps follow from an assessment of when a storm could intensify and where the risk of disruption is greatest. Once engineers are on-site, they receive repair advice drawn from captured images or video, and essential parts are redirected automatically. The assistant making the assessment and giving the advice is Resolve, which IFS Nexus Black built on Claude.